A home-made shell script at a used-car pricing startup reads and rewrites the `ant` CLI's saved sign-in settings with text-replacement tricks. Femi inherited it and suspects the tool already offers something better.

It does. The `ant` CLI, the command-line tool for the Claude API, stores each sign-in under a profile, and the `ant profile` subcommands inspect and edit profile state directly. Two of them read, and one writes:

```bash
ant profile list                                             # inspect: the profiles
ant profile get --profile other-ws                           # inspect: one profile
ant profile set workspace_id wrkspc_01... --profile other-ws # change a key
```

Femi can replace the script's reads with `list` and `get`, and its writes with `set`, provided they touch the writable keys: `workspace_id`, `base_url`, `organization_id`, `scope`, `client_id` and `console_url`. A `workspace_id` change does not rebind issued credentials, so it must be followed by `ant auth login` under that profile.